`imchat:bot` is the Zoom classic OAuth scope whose description is "Enable Chatbot within Zoom Team Chat Client". Like every scope, it is an app permission with a list of associated APIs, and here there are four: Send Chatbot messages, Edit a Chatbot message, Delete a Chatbot message and Link Unfurls. It sits in the Chat group of `classic-scopes.md`, the scope reference in the oauth skill of the Zoom plugin published in anthropics/knowledge-work-plugins.